Setting `is_error: true` on a `tool_result` lets a harness, the code that executes tool calls, report a naming mistake back to Claude Sonnet 5.5. It suits calls that the harness doesn't accept, where the tool name has the wrong letter case or a known parameter arrives under a slightly different name. The result should state the exact expected name, such as `Bash` for a call made to `bash`. Claude Sonnet 5.5 usually corrects the call on its next turn.